Anthropic's clinical-note-extract skill, in the anthropics/healthcare repository, lists default plausibility ranges for basic patient measures: age from 0 to 130 years, weight from 0.3 to 700 kg, and height from 20 to 275 cm. The skill uses them only when the schema omits `range`. They serve as sanity bounds rather than normal ranges, and a value from a clinical note that lands outside them should be flagged, not dropped.